**`<ORGANIZATION_UUID>`: source and format**

`<ORGANIZATION_UUID>` appears in `customer-key-setup.md`, the key instructions that a platform sends to an Enterprise Frontier Safeguards (EFS) customer, and the platform replaces every occurrence before sending. The value is shown in the Claude Console on the organization settings page, at platform.claude.com/settings/organization. Use the UUID alone, with no `org_` prefix. A platform should read it from the organization that carries its customers' traffic. The ID of the platform's internal organization is the wrong one for this file.